Every Monday an engineering manager sends Lucía, the team's only analyst, a handful of small requests: how many accounts signed up through the new flow, and why the error rate moved. Each takes a short query, but together they consume her morning. The company is already building an internal assistant and she wonders whether it could take these.

It can, if the data is in Snowflake. For an "Ask the Company" agent in Claude Cowork, an agent that answers engineers' questions across company systems, the Snowflake connector lets Claude query the warehouse for "how many" and "why did the metric move" questions. This connector is optional: it sits alongside Confluence (through the Atlassian connector) and GitHub, which cover documentation and code. Lucía's team adds it like any other connector and controls the permissions and access Claude gets.